**Are user profiles and the ZDR terms a package deal? It feels like one comes with the other on Claude Platform.**

They aren't a package. User profiles work without the terms for offering zero data retention (ZDR): your company can create profiles for its end customers (the customers it serves Claude to) and send their IDs on requests without accepting those terms.

The dependency runs the other way. Offering ZDR relies on sending user profile IDs, yet ZDR doesn't extend to the profiles. An eligible end customer's requests can get ZDR while that customer's user profile stays outside it. Having a user profile also doesn't make an end customer eligible for ZDR, because eligibility is a separate check.